**Meridian's scoring script**

The scoring script in Claude Academy's fictional Meridian eval checks each field that a Claude model extracts from a project report against the expected answer. Two fields, the project ID and the schedule status, must match exactly. The third, the top risk, is a sentence, so the script compares it more loosely and allows slight changes in wording. One report counts as one task, and a model completes that task only when all three fields are right.